**Q: I'm not great at writing log queries. Could I just ask Claude Code in normal English what's happening in our logs?**

Yes. Claude Code can write the query, run it, and report what stands out, all from a plain-English request. The condition is that your data warehouse or log store has been added as a claude.ai connector or an MCP server. With that in place, try a prompt like this:

```text
show me all failed logins for the auth service over the past 24 hours. write the query, run it, and tell me what stands out
```

The prompt names the event (failed logins), the service (auth), and the time window (24 hours). Substitute your own service and window.